Slides, not faces, are what Hana needs. She maintains a Linux tool for an engineering team that already captures a presenter's camera, and now the team wants the presenter's shared screen as raw data too. She wonders whether screen sharing needs a separate mechanism to learn.

It does not. In the Zoom Video SDK for Linux, according to the Zoom plugin's singleton-hierarchy guide in anthropics/knowledge-work-plugins, receiving another user's raw share works the same way as receiving their video. Hana takes the presenter's share pipe, an `IZoomVideoSDKRawDataPipe*` obtained from `GetSharePipe()`, and calls `subscribe` with a resolution and a delegate object that handles the incoming data:

```cpp
IZoomVideoSDKUser* user = /* get from session */;
IZoomVideoSDKRawDataPipe* sharePipe = user->GetSharePipe();
sharePipe->subscribe(ZoomVideoSDKResolution_1080P, new ShareDelegate());
```

The guide's share example uses `ZoomVideoSDKResolution_1080P`, where its video example uses `ZoomVideoSDKResolution_720P`; the call has the same shape in both.